A manufacturing plant has Windows PCs that haven't received a new version of the Claude app in a long while. Petra added one line to the machine-wide policy to slow down future updates, and users on the oldest PCs soon reported that their local settings were turned off.

The line named `releaseChannel`, the Claude Desktop key that chooses between the default `stable` channel and the slower `staggered` one. App versions from before `releaseChannel` existed may reject a Windows or Linux machine policy that names it, and then turn off local settings.

Before putting the key in such a policy, Petra should check whether any device still runs a version that predates it. On Linux the key brings this risk with no benefit, since `releaseChannel` has no effect there; it also has no effect on Microsoft Store installs.